`inference_geo` has no role on Amazon Bedrock or on Claude Models on Google Cloud (Google managed). On those two platforms the endpoint URL or the inference profile determines the region where Claude's inference runs, which makes the Messages API parameter not applicable. Similar names hide a real difference: Claude Platform on AWS and Claude Models on Google Cloud (Anthropic managed) are separate offerings, and both do accept `inference_geo` for Claude 4.6 and later models.